**Desktop Commander: local files and terminal for Claude**

Desktop Commander is an extension offered on the Claude marketplace. Its listing sums it up in one line: "Build, explore, and automate on your local machine with access to files and terminal." Through the extension, Claude gains access to the files and the terminal on the user's own computer, and the user states tasks in natural language.

Two capabilities sit at the center of the description. One is local filesystem access, meaning the files and directories stored on the machine. The other is full terminal control, meaning the command line. According to the listing, Desktop Commander combines the two to handle technical tasks, and the range it describes runs from organizing repositories to creating complete applications.

Four main uses are named:

1. **Build from scratch.** The user creates features and applications with simple commands.
2. **Manage development environments.** This covers setting up servers, configuring systems and handling processes.
3. **Manage context and documentation.** The user keeps track of project details and technical specifications.
4. **Explore existing codebases and projects.** The aim here is to navigate and understand complex repositories.

The listing also makes a claim about technical skill. It says that the extension "bridges technical skill gaps by providing full command-line superpowers through an interface that understands your intent and handles complexity automatically." This is the listing's own description of the product.